**Reply to a colleague whose MCP tunnel runs an alpha chart**

Hi Tomás,

You asked whether your Claude Enterprise MCP tunnel has to be rebuilt from scratch, since your cluster runs a `3.0.0-alpha` release of the Helm chart. It doesn't. The tunnels that must be replaced are those whose page in **Organization settings > Tunnels** carries the banner "This is a beta tunnel". They can't be upgraded in place, and their replacement gets a new domain. Yours is upgraded instead, and it keeps its ID, its domain and its connectors. The upgrade can cut long calls, so think about when you run it.

Please hold off on creating a token or upgrading for now. Alpha releases use different values and image names, and the steps come from our Anthropic account team. Contact them first.

You also wondered whether we still have access. Research preview access doesn't carry over, although a research preview tunnel in claude.ai keeps working. The check is on the tunnel's page: a **Beta** badge or a **Beta token** there means the organization has access to MCP tunnels. You mentioned seeing a **Beta token**, so we're covered. Had the page shown neither, we would have needed to ask the account team for access.

One thing to remember for later upgrades: once the tunnel is on release 3.0.0 or later, don't rotate the Beta token as part of an upgrade. Rotation disconnects the tunnel clients that use the token.

Regards,
Ines